**Q: Our CRM doesn't have a Cowork connector, so I take it the Small Business plugin's onboarding hits a dead end there?**

Not in the example that Anthropic gives for smb-onboard, the plugin's onboarding skill. Branch B of that example covers an owner whose tool has no Cowork connector, using Pipedrive as the CRM (customer relationship management tool). Claude tells the made-up owner there is no Pipedrive connector yet and offers two routes.

One is connecting Pipedrive through Zapier, which takes about ten minutes of setup, after which lead scoring and drafted follow-ups work from inside it. The other is working from a CSV file: the owner exports leads whenever a call list is wanted, and Claude works from that export. Claude then asks which route the owner prefers.